**Worked Example: A Project Lead's Week with the Ando Plugin**

This illustration follows a project lead whose team uses Ando. The Claude marketplace lists Ando as a plugin for team messaging between people and AI agents, one that lets users read shared conversations, locate decisions with source links, and send team updates with context.

On Monday the team has no agent connected. That situation matches the ando-connect-first-agent skill, which is meant for agent onboarding or a first working connection. With it the lead connects a first Ando agent, chooses the agent's conversation access and app access, and verifies a real exchange.

The lead is then away for two days. Back on Thursday, she wants to know what changed in the project's channel since Monday evening. The fitting skill is ando-catch-up, which summarizes activity in a channel, a project, or a bounded time window. Its summaries cover decisions, blockers, and requests, and it is also intended for project updates.

Suppose the summary shows a discussion that ended with no one assigned to act. Here ando-coordinate-work applies, since it turns Ando discussions into next steps, owners, and tasks. The lead uses it to plan follow-ups. On Friday she uses it again to update existing work and track the commitments people made. When the team agrees on what to announce, the skill can draft and send the agreed coordination message.